A lab coordinator has been pasting more and more scientific know-how into the prompt of her research assistant agent. The prompt now holds procedures for many tasks, though any one request needs only a few of them.

Agent Skills are meant for this situation. As Anthropic's guide "Building effective AI agents" describes them, Skills are a structured way to give an agent specialized knowledge, workflows and tool integrations beyond its base capabilities. Each Skill acts as a modular capability package that the agent draws on when it needs it, as an alternative to encoding all domain expertise directly in prompts. The coordinator can move each body of expertise out of the long prompt and into its own Skill, leaving the agent to use the relevant package for the task at hand.